**Questions and Answers: Preparing to Deliver a Research Talk with Claude**

*What does Claude produce, and what is left for me?*
Claude Academy's "Turn research into presentations" use case, an Education exercise of about 15 minutes in Claude.ai, has Claude convert a paper and its supporting data into slide outlines and speaker notes. They point out the compelling findings, a structure for the story and helpful visuals. That is a framework for building the presentation, and follow-up prompts help you prepare to deliver it.

*Can I rehearse out loud?*
Yes. Voice mode on a mobile device transcribes your spoken presentation so that Claude can give feedback. Practicing this way catches unclear explanations before the actual talk. A suitable prompt is: "I'm going to present my main findings as I would during the actual presentation. Tell me if my explanation is clear, if I'm missing important nuances, or if I should emphasize different aspects."

*What if I struggle to explain part of my own work?*
Name those parts for Claude. It can help you express the complex concepts in clear language and offer relevant analogies.

*How do I get ready for the audience's questions?*
Ask Claude to anticipate them. The example prompt reads: "Based on this presentation, what questions might professors ask? What are potential counter-arguments or opposing viewpoints I should prepare to address? I'll give you my responses and you can help me strengthen my answers." You supply the answers yourself, which develops your thinking and gives you practice, and Claude helps improve them.